**Is there a tidy way to wrap skill version creation in Python so a failed upload doesn't crash my notebook?**

The Claude Cookbook notebook on custom skills defines a small helper for this, `create_skill_version`. It is notebook code built on the Anthropic Python SDK, and it puts `client.skills.versions.create` inside try/except:

```python
from anthropic import Anthropic
from anthropic.lib import files_from_dir

def create_skill_version(client: Anthropic, skill_id: str, skill_path: str):
    try:
        version = client.skills.versions.create(skill_id=skill_id, files=files_from_dir(skill_path))
        return {
            "success": True,
            "version_id": version.id,
            "created_at": version.created_at,
        }
    except Exception as e:
        return {"success": False, "error": str(e)}
```

A successful call gives you the version ID and creation time. A failed call gives you the error text. Check `result["success"]` first, because `version_id` and `created_at` are present only on success and `error` only on failure.